**Getting work back after an Office app shuts down**

An Office app can close while Claude for M365 is partway through a request. Two things follow: recover the work, then begin a new chat with a smaller request. Recovery starts with reopening the file and looking for the Document Recovery pane. If the app was Excel, you can also open File, Info, Manage Document and choose Recover Unsaved Workbooks.